Hannah administers a workspace in which some agent sessions come from deployments and others are started directly by developers. To tell them apart, her team adopted a habit of typing a prefix into each session's title, and people forget to do it.

Claude Managed Agents (beta) records the origin without any naming convention. The session object, as returned by Create Session (`POST /v1/sessions`), has an optional `deployment_id` field of type string or null. It holds the deployment ID when the session was created from a deployment reference, and it is null otherwise.

```json
{
  "deployment_id": null
}
```

Hannah's report can group sessions by the `deployment_id` string and place those with null in a group for sessions created some other way. Since the field is optional, her script should also cope with the key being missing.